`checkJacksonVersionCompatibility`, available on `AnthropicOkHttpClient` and `AnthropicOkHttpClientAsync`, is used to disable the Jackson version check in the Anthropic Java SDK. Jackson is the SDK's JSON library, and the check throws an exception at runtime on detecting an incompatible version, such as one that overrides the default in Maven or Gradle config. Disabling the check is meant for cases where the exception was thrown but the developer is certain the version is compatible. Correct SDK behavior is not guaranteed once the check is off.